**My coworker started a task with `@Claude` in our Slack channel and then went home. Do I have to start over to change direction, or wait for her?**

Neither, if your channel is on Claude Tag. Anyone can reply in the thread to steer the work, so you can post your change right there. The result also remains where the team can see it and pick it up.

This follows from how Claude Tag treats channels: the work belongs to the channel, not to whoever made the request, and each thread has one persistent session shared with the channel. The earlier Claude in Slack spawned a session per request and answered as the individual user who had linked a claude.ai account.